**Code review: the reply-and-speak step of a Claude voice assistant**

The change under review implements the second half of the pipeline from the Claude Cookbook notebook "Low latency voice assistant with ElevenLabs" (November 24, 2025). In that pipeline, ElevenLabs transcribes the user, Claude composes an answer, and ElevenLabs voices it. The code is Python, and `anthropic_client`, `elevenlabs_client` and `transcription` are created earlier.

```python
voices = elevenlabs_client.voices.search().voices
VOICE_ID = voices[0].voice_id

claude_full_response = ""
with anthropic_client.messages.stream(
    model="claude-haiku-5-5",
    max_tokens=1000,
    output_config={"effort": "low"},
    messages=[{"role": "user", "content": transcription.text}],
) as stream:
    for text in stream.text_stream:
        claude_full_response += text

audio_buffer = io.BytesIO()
audio_generator = elevenlabs_client.text_to_speech.stream(
    voice_id=VOICE_ID,
    output_format="mp3_44100_128",
    text=claude_full_response,
    model_id="eleven_turbo_v2_5",
)
for chunk in audio_generator:
    audio_buffer.write(chunk)
```

**Voice selection.** Taking the first result of `voices.search().voices` matches the notebook. Each voice also has a `name`, which the notebook prints beside the `voice_id` to show which one was selected. To see the available model identifiers, loop over `elevenlabs_client.models.list()` and read `name` and `model_id`.

**Claude call.** The shape is right for the Anthropic Python SDK. `messages.stream` is opened in a `with` block, `stream.text_stream` supplies the text piece by piece, and concatenation yields the whole reply. Streaming from Claude is the notebook's tool for minimizing latency.

**Speech call.** Using `text_to_speech.stream` with `eleven_turbo_v2_5` cuts the silence before the voice starts. The notebook's sample run received its first audio chunk 0.39 seconds after making this call.

**One observation.** The speech request is sent only after the Claude loop ends, because it takes `claude_full_response` as a finished string. The two stages are each streamed, but separately.